A hiking trip planner needs forecasts, and its developer wants to show Claude that the temperature unit can be given or left out when calling the weather lookup. He is unsure where sample calls belong in the request.

In the Claude Messages API, they go in `input_examples`, an optional field at the same level as `name`, `description` and `input_schema` in the tool definition:

```json
{
  "name": "get_weather",
  "description": "Get the current weather in a given location",
  "input_schema": {
    "type": "object",
    "properties": {
      "location": {"type": "string", "description": "The city and state, e.g. San Francisco, CA"},
      "unit": {"type": "string", "enum": ["celsius", "fahrenheit"], "description": "The unit of temperature"}
    },
    "required": ["location"]
  },
  "input_examples": [
    {"location": "San Francisco, CA", "unit": "fahrenheit"},
    {"location": "Tokyo, Japan", "unit": "celsius"},
    {"location": "New York, NY"}
  ]
}
```

Only `location` is required. The first two samples demonstrate both `unit` values, and the New York sample omits `unit`, showing that a call without it is well formed. The definition is passed in the request's top-level `tools` parameter.